`allowed_domains` and `blocked_domains`, the lists that include or exclude sites for the Claude API web search tool, share one entry format. Each entry is a bare domain such as `example.com`, optionally followed by a path such as `example.com/blog`. The scheme is left off. Only one of the two lists may appear in a request, and using both returns a 400 error.

```json
{
  "type": "web_search_20250305",
  "name": "web_search",
  "allowed_domains": ["example.com/blog"]
}
```